An app that wants to find a conversation again later needs its session ID. With the Python Claude Agent SDK, the ID is captured while iterating over the messages from `query()`, by watching for the `ResultMessage`. The final text in `msg.result` can be empty, so `msg.result or ""` guards against that. A missing `ResultMessage` points to the API key or SDK version.

```python
session_id = None
async for msg in query(prompt=prompt, options=opts):  # opts: ClaudeAgentOptions
    if isinstance(msg, ResultMessage):
        session_id = msg.session_id
        preview = (msg.result or "")[:80]
if session_id is None:
    raise RuntimeError("No ResultMessage received; check API key and SDK version.")
```